**Picking a shared credential that outlasts its creator**

When one secret serves many repositories, it should continue to work after the person who made it has left. An OAuth token from `claude setup-token` is a poor fit, since it is bound to the subscription of whoever ran the command. For a Claude Code GitHub Action secret shared across repositories, the credential to choose is a Claude Console API key that survives its creator's departure, such as a service account key scoped to a single Console workspace.